**How many tools does the Cloudinary connector expose, and what ground do they cover?**

The Cloudinary connector's page in the Claude marketplace lists 22 tools. Grouped by purpose, they cover uploading assets, downloading them, editing and deleting them, listing them, working with folders, relations between assets, search, and usage details. A few examples across those groups are `upload-asset`, `download-asset`, `asset-update`, `delete-asset`, `list-files`, `create-folder`, `create-asset-relations`, `search-assets` and `get-usage-details`. Each one appears on the listing by name only.